**We already have our own tool called `wait` that sleeps for a while. Will that work for async tool calls?**

No. Async tools in the Claude API, which let you answer a slow call at once and deliver its output later, rely on a specific wait tool, and a custom tool that happens to be named `wait` isn't recognized as it. On a model that supports async tools, the entry you need looks like this:

```json
{ "type": "wait_20261101", "name": "wait", "max_wait_seconds": 600 }
```

You also can't list both, since `tools` may not contain the wait tool alongside a custom `wait`. If you still want your sleeping tool, rename it, then add the entry above.